**Helm says `chart reference digest mismatch` on our Claude Enterprise MCP tunnel chart. The error prints the registry's digest, so I can paste that into my command, right?**

Don't copy it. The digest that the registry reports in that error can belong to a chart that was replaced, so it isn't a value you have verified. Check two things in your Helm command instead: the chart version and the digest. Compare both with your own records, or with the MCP tunnel releases list. When one of them is wrong, you've found the mismatch. When both turn out to be correct and Helm still stops, contact your Anthropic account team.